**Why Claude Desktop asks users to allow a gateway address**

A one-time request to allow a gateway address, repeated whenever that address changes, began appearing in Claude Desktop with release v1.28929.0 on 2026-08-11. It applied when a bootstrap server, the provider of remote configuration, delivered the address, and the value did not take effect until the user agreed. Users saw no such request if device management had supplied the bootstrap URL or if the trust setting was `true`. The setting and its consent prompt are called `trustBootstrapDelivery`, and the address being approved is the key `inferenceGatewayBaseUrl`.